# Escalating effort only when a task fails

The effort parameter on the Claude Platform governs how much thinking, tool calling and self-verification a model does, and lower levels usually cost less per task. For tasks whose result can be checked, the cheapest policy is not any single fixed level. Every task runs at a low level first, and only the ones that fail run again at a higher level.

Anthropic computed this policy task by task from Claude Opus 5.5 effort runs on a subset of SWE-bench Pro, a coding benchmark in which tests check the agent's work. The re-run costs below include the failed cheap attempts.

| Policy | Tasks solved | Cost per task |
| --- | --- | --- |
| `low`, failures re-run at `high` | About 97% | About $0.17 USD |
| `medium`, failures re-run at `high` | About 97% | About $0.24 USD |
| Everything at `high` | 95.3% | $0.29 USD |

At `low`, Claude Opus 5.5 failed 13% of tasks. Re-running those at `high` gave a slightly better pass rate than running everything at `high`, at a little over half the cost.

The reason to adopt the policy is the saving. The small accuracy gain comes mostly from having a second attempt: re-running the failures of one `high` run at `high` scores about the same and costs more.

Two conditions limit where the policy applies. It needs a failure signal, which here was the benchmark's own tests, and a checker that accepts bad work lets those failures through without a re-run. It also costs time, because each first-pass failure takes the wall-clock time of two runs.